**`AZURE_FEDERATED_TOKEN_FILE` in the path to the Claude API**

`AZURE_FEDERATED_TOKEN_FILE` points to the Kubernetes-projected service account token inside an Azure Kubernetes Service (AKS) pod that uses Entra Workload Identity. That file is the input to the first of two hops. In hop one, the pod submits its contents to Microsoft Entra's token endpoint as a federated `client_credentials` assertion and receives an Entra access token. In hop two, the Entra access token is exchanged at Anthropic's `POST /v1/oauth/token` for the access token used to call Claude.